**How do Agent Skills avoid cluttering Claude's context with material that has nothing to do with the current request?**

They load in stages, an approach called progressive disclosure. Its purpose is to keep only relevant content in the context window at any given time.

At startup, Claude loads each Skill's metadata, meaning its `name` and `description`. When a request matches a description and triggers that Skill, Claude reads the instructions in `SKILL.md`. Bundled files such as extra guides, reference material and scripts come last, as needed.

Suppose a user asks Claude to extract and summarize text from a PDF with a custom `pdf-processing` Skill installed. Claude reads that Skill's `SKILL.md`, determines that form filling isn't needed, and skips `FORMS.md`. Other installed Skills stay at the metadata stage.